**Python stdio MCP servers in Claude Code plugins**

A Python MCP (Model Context Protocol) server can run over stdio in a Claude Code plugin, as a local child process that talks through stdin and stdout. The `command` is `python` and the `args` run a module with `-m`. The plugin-dev mcp-integration reference advises setting `PYTHONUNBUFFERED` for Python servers, and its example does so in `env`:

```json
{
  "python-server": {
    "command": "python",
    "args": ["-m", "my_mcp_server"],
    "env": {
      "PYTHONUNBUFFERED": "1"
    }
  }
}
```